**`POST /slack_channels` in the Claude Tag API**

`POST /v1/organizations/claude_tag/slack_channels` sets up a Slack channel for Claude. The body holds a `slack` object with Slack's workspace and channel IDs, along with any `settings` you want. It doesn't add Claude to the channel in Slack, which someone in the channel still does. For a private channel, add Claude in Slack first. The Claude Tag API is in beta and open to Claude Enterprise organizations.

```bash
curl -X POST \
  "https://api.anthropic.com/v1/organizations/claude_tag/slack_channels" \
  -H "content-type: application/json" \
  -H "x-api-key: $ANTHROPIC_API_KEY" \
  -H "anthropic-version: 2026-10-21" \
  -H "anthropic-beta: experimental-claude-tag-2026-10-21" \
  -d '{
    "slack": {
      "workspace_id": "T01ABCD2EFG",
      "channel_id": "C05HJKL6MNP"
    },
    "settings": {
      "enabled": true,
      "instructions": "Answer in the language of the question."
    }
  }'
```